**What happens if my fallback credit token is bad? Do I get an error, or do I just get charged full price?**

That depends on the redemption mode. Fallback credit (beta) on Claude Platform, where a refused request returns a token that you redeem on a retry with another model, has two modes: `strict` and `best_effort`.

| Situation | `strict` | `best_effort` |
| --- | --- | --- |
| Token check fails | 400 error, nothing billed | Served at the normal price |
| Redemption is unavailable | 529 error | Served at the normal price |

So `strict` stops the retry in both situations, while `best_effort` answers it without the credit. `best_effort` doesn't remove every error: a retry that continues a partial response can still return a 400.